When Claude Approvals (beta) evaluates a GitHub pull request, its content, classifier prompts and tool calls never arrive at a Claude Enterprise organization's AI security server, and that holds for custom classifier runs too. The server likewise receives nothing for Code Review (research preview) runs on pull requests, Claude Security (beta) hosted scans of connected repositories, or Anthropic's model calls that assemble smart reports. Results are visible to the organization, while transcripts aren't. Such Anthropic-run calls aren't governed requests under Inference hooks, the feature that collects allow or deny verdicts before inference.